Will requests be refused if Anthropic can't write to your bucket? Under Enterprise Frontier Safeguards, which is in beta, it depends on what the storage holds. If only the storage for readable Transcripts and Safety Correspondence fails, requests on Claude Platform and Claude Platform on AWS go on, although Transcripts and Safety Cases don't arrive there during the failure. If the failing storage holds Sealed Safety Data, the prompts, responses, and model reasoning encrypted in Anthropic's format, requests work for up to 24 hours and might be refused afterward. That window is the grace period.